At a ski resort, the snow-report writer and a few terminal scripts all reach Claude through an in-house gateway that picks the caller's key out of `X-Api-Key`. The team is planning its move to the Anthropic SDKs and the `ant` command-line tool for API version `2026-10-21`, and needs to decide what happens to the gateway.

Those releases send the key as `Authorization: Bearer <key>`, so a proxy or gateway that reads or sets `X-Api-Key` leaves two options:

1. Change the proxy or gateway to use `Authorization`.
2. Leave it as it is, and have the client send the key in `X-Api-Key` itself.

The terminal scripts belong in the plan too. When `--base-url` or `ANTHROPIC_BASE_URL` points `ant` at the gateway, the gateway receives the key in `Authorization`. The Claude API itself does not force the choice, because it accepts a key in either header.